`GET https://api.anthropic.com/v1/compliance/activities` is the request that reads the Activity Feed in Anthropic's Compliance API. The feed is a record of activity across an organization in six areas: authentication, chat, file, project, administrative, and platform. Results come back in reverse chronological order, which puts the most recent activity at the top of the response and progressively older entries after it.